**Design systems in a Claude Desktop on 3P export**

An export from Claude Desktop on third-party (3P), the zip file used to take data to a new device, doesn't move design systems that the user added on the computer. The user copies each design system's folder to the new device and adds it again. Those folders don't hold the changes that Claude made to a design system after it was added.